**Partial streamed answer, then nothing. What does the SDK thread helper hold on to, and how do I redo that turn?**

When a stream ends mid-response, the helper for Claude's message threads (beta, header `message-threads-2026-08-12`) retains the finished content blocks plus whatever text arrived. No automatic retry happens. If you simply send your next message, that turn goes out as a new create request with the full conversation.

To resend the interrupted turn instead, call the send method without messages, as in this Python line:

```python
thread.send()
```

Go and C# use `Send()`, and Ruby uses `send_message()`. One exception applies: with a strict tool or a JSON output format, don't run any tool calls from the partial response, and start a new thread that leaves that response out.